At a small machine shop, the CAD package is not hooked up to the quoting tools. The estimator has a paper print and a deadline, and wonders whether the labor calculation can run without a generated model.

It can. The claude-for-manufacturing plugin's geometry estimate contract, which defines the part description that the `quote-build` skill derives hours from, must be hand-authorable. Where Fusion is not connected, an estimator can type the feature list from the drawing into the same shape, and the hours step runs on it exactly as it would on a generated estimate.

Two design choices follow from that requirement. Every field that only a model could supply may be null, and the required core is limited to what a person reading a print can fill in. The estimator records `origin` as `hand_entered` and `cad_backend` as `none`.